# Comparison: a budget on the deployment and a budget on the session

Claude Managed Agents (beta) accepts a spending cap in two places: on a session, and on a scheduled deployment, which starts sessions on a cron schedule. Both use the same object shape, such as `{"type": "limit", "max_list_cost": {"amount": "2000", "currency": "USD"}}`. The amount is in cents, so this one is $20.

| Question | Deployment budget | Budget of a session it started |
|---|---|---|
| What is it? | An optional `budget` (C# and Go `Budget`) passed on create or update | A copy made when the session starts |
| What does it bound? | Every run separately, with no cumulative ceiling | That session's own list cost |
| What happens at the cap? | Each run can spend up to about $20 with `"2000"` | The session pauses with `budget_reached` |
| How is it changed? | Update the deployment; later runs are affected | Through the session itself |
| Can it return after removal? | Yes | No |

One consequence is that calling `client.beta.deployments.update(deployment.id, budget=...)` in Python leaves a running session with its original cap.

To remove the deployment's cap, send `"budget": null`. Several SDKs express this with their ordinary empty value: `budget=None` in Python, `budget: null` in TypeScript, `budget: nil` in Ruby and `Budget = null` in C#. The CLI takes `--budget null`. Four SDKs need a specific construct:

- Java: `.budget(Optional.empty())`
- Rust: `.budget(Nullable::Null)`
- Go: `Budget: param.NullStruct[anthropic.BetaManagedAgentsBudgetLimitParam]()`
- PHP: `requestOptions: ['extraBodyParams' => ['budget' => null]]`